**The `ce-plugins-2026-09-01` beta header**

`anthropic-beta: ce-plugins-2026-09-01` is a header that the List Plugin Versions endpoint of Anthropic's Plugins API (Claude Enterprise organizations only) accepts but does not require. Leaving it out adds an obligation, because a request without it must send `anthropic-version`. This call omits the beta header and includes the version header:

```bash
curl https://api.anthropic.com/v1/organizations/plugins/$PLUGIN_ID/versions \
    -H 'anthropic-version: 2026-10-21' \
    -H "Authorization: Bearer $ANTHROPIC_API_KEY"
```